**A quick look at how the security server is doing**

An engineer at an e-learning company has just connected an AI security server to Claude Enterprise through Inference hooks, which hold prompts for an allow or deny verdict. During rollout he has been tailing server logs to guess whether calls are failing.

The endpoint health area of the Inference hooks settings page in claude.ai summarizes it in five items:

* **Endpoint status:** Healthy, Tripped, Not enforcing, or Not configured before an endpoint is saved.
* **Failures per minute:** webhook failures averaged over the last 2 minutes.
* **Block rate:** denials as a share of the server's verdicts, displayed while the rollout percentage is below 100.
* **Circuit breaker tripped:** when the breaker, which stops enforcement after sustained server failures, last tripped, if it has.
* **Recent errors:** the latest failures.

At a 100 percent rollout, he should not expect to see **Block rate**.